**Q: What should I write in the instructions box of a Claude project for NDA reviews?**

Project instructions apply to each chat started in that project. Cover which party you sign as, which file governs the review, how much to read, what to do with documents Claude can't open, and what conclusions are off limits. For example:

```
We sign as the receiving party unless I say otherwise. Review only against the positions in nda-playbook-v3.docx, and read the whole agreement, schedules included, before you report anything.

If the agreement refers to a document you can't open, name it. Do not state a legal conclusion the playbook doesn't support.
```

Change the party and the file name to match your team, and add the named playbook to the project's files.